# Questions and answers: who can obtain a work secret in a Claude Managed Agents self-hosted sandbox?

In self-hosted sandboxes for Claude Managed Agents on Kubernetes, the dispatcher (`cma-dispatcher`) gives each sandbox pod a work secret for its session. A sandbox pod has a `fetch` container, which collects that secret, and a `worker` container, where the agent's commands run.

**Can a command that the agent runs reach the dispatcher over the network?**
Yes. A Kubernetes NetworkPolicy selects whole pods, so a command in the `worker` container can connect to the dispatcher's port just as `fetch` does.

**What stops it from collecting a work secret?**
A credential check. The dispatcher releases a work secret only to a request that carries the service-account token or the nonce, and the `worker` container has neither.

**Which credential does `fetch` use on the upstream Agent Sandbox controller?**
A Kubernetes service-account token scoped to the dispatcher. In this setup the sandbox is taken from a warm pool.

**Why is the GKE add-on different?**
Its admission policy bans every kubelet-issued credential in a sandbox pod. The dispatcher creates the sandbox itself and generates a nonce, a random value for that one sandbox, stored in a Secret that only `fetch` reads.

**Is the nonce single-use?**
No. For as long as the sandbox exists, the dispatcher accepts it each time it is presented. The limit is on origin: the request must come from the address of the sandbox's running pod.